**My laptop rebooted halfway through tuning my Claude app with `/claude-api hillclimb`. Where does the loop remember which round it was on?**

In `_state.json`, inside the working directory (`.claude/hillclimb/<flow>/` by default). Hill-climbing means running a fixed eval, changing the app and rerunning over several rounds, possibly across sessions, and this file holds the loop's state plus the report's configuration. Progress is in `current_round` and `best`, where `best.round` counts from 0 (the baseline). `goal` names the metric being optimized, its direction and the metrics to hold. Other keys are `reps`, `approve_each_round`, `harness_paths`, `harness_sha`, `metrics`, `perf_fields` and `prices`. Only the split ids, `train_ids` and `test_ids`, are required.

```json
{ "current_round": 2, "reps": 2,
  "goal": {"target": "pass", "direction": "higher", "hold": ["cost_usd"]},
  "approve_each_round": false,
  "best": {"round": 1, "test_score": 0.70},
  "train_ids": ["case_01"], "test_ids": ["case_17"] }
```